**Q: Retry after a structured output mismatch: same message thread or a new one?**

A new one. On models later than Claude 5.5, a response that doesn't match your JSON schema can stop with `schema_enforcement_failed`, and recovery requires keeping it out of the conversation history. With Claude's message threads, that response can stay in the thread. Send the retry in a new create request, which starts a new thread without the failed response.

Streaming adds a second case. If a thread stream has already sent part of a strict tool call when enforcement fails, it ends with an `error` event, so your stream handler has to deal with that event as well. Server tools might have run already, and they can run again on the retry.